**Looking for a second agreement**

A developer at a sports analytics company has two items on her checklist. Scouting traffic should keep its encrypted records in the company's bucket, and a fan-facing workspace should stay on Anthropic's storage but use the company's encryption key. She expects a separate sign-off for each.

On Claude Platform, accepting the EFS and Enterprise Data Controls terms grants both. Enterprise Frontier Safeguards (EFS), in beta, is Zero Data Retention with customer-owned storage. Enterprise Data Controls allows a customer-managed key, or turning off Anthropic Human Review, on Anthropic-managed storage.

If the Programs page in the Claude Console doesn't list Enterprise Frontier Safeguards, the company applies first. After Anthropic confirms eligibility, an Organization Admin accepts the terms on that page. Acceptance gives EFS access only to organizations that don't process protected health information, and a Business Associate Agreement with Anthropic doesn't change that.